`baseURL` is an option of the `AnthropicGoogleCloud` client in `@anthropic-ai/google-cloud-sdk`, the TypeScript SDK for Claude Models on Google Cloud (Anthropic managed). When set, it overrides the base URL that the client would otherwise derive from `project`, `location` and `workspaceId`. The same override can come from the `ANTHROPIC_GOOGLE_CLOUD_BASE_URL` environment variable.

```ts
const client = new AnthropicGoogleCloud({
  baseURL: 'https://my-proxy.example.com',
});
```